# Decision guide: does your project fit Claude Platform on AWS?

Claude Platform on AWS is operated by Anthropic, uses Claude API endpoints, and adds AWS authentication and billing. Most features match the first-party Claude API, so the decision turns on a short list of exceptions.

**Are you building on Claude Managed Agents?** It is available. Agents, environments, and sessions are there, along with multiagent orchestration, scheduled deployments, webhooks, credential vaults, memory stores, and self-hosted sandboxes. Session and worker behavior has a few differences from the first-party version, such as memory stores being limited to sessions on cloud environments.

**Does your app authenticate with OAuth?** OAuth authentication is not supported. Plan on SigV4 (AWS request signing) or an API key.

**Do you want signing in with Claude (beta)?** Create the app in an organization on the first-party Claude API, because Claude Platform on AWS doesn't offer this feature.

**Does the code depend on fast mode or OpenAI-compatible API endpoints?** Neither is currently available on Claude Platform on AWS.

**Where do your MCP servers live?** Only MCP servers exposed over the public internet are supported. MCP tunnels are not available, so a design that relies on a tunnel to reach a server doesn't transfer.

**Do you use linked billing or workload authorization grants?** Both are beta features, and both are currently missing from Claude Platform on AWS.

**Do you report on Claude Code?** The Claude Code Analytics API is not available, and neither is the Claude Code workspace with automatic rate limits. Claude Code usage shows up in the general usage view, with no dedicated screen.